Most of Tomasz's customers meet him at his weekend coffee stall or follow him on social media, and few visit his website. He wants them to receive his monthly newsletter and needs ways to collect addresses where they already are.

Email List Growth - Automations.app, a plugin in the Claude marketplace, reaches past the website. Its listing says it helps capture newsletter subscribers through social DMs (direct messages), comment keywords, QR codes, offline events, quizzes, referrals and blog traffic.

For Tomasz, QR codes and offline events fit the stall, while social DMs and comment keywords fit his followers. Referrals, quizzes and blog traffic are the other routes the listing names. He can start by selecting "Add to Claude" on the plugin's marketplace page.